# Troubleshooting: a Claude Code command is missing or unavailable

Typing `/` in Claude Code lists the commands available to you. Several commands depend on your version, plan, platform, or environment, so check the conditions below.

**`/setup-bedrock` is not in the menu.** This is expected until `CLAUDE_CODE_USE_BEDROCK=1` is set. Type the command name in full. It opens an interactive wizard for Amazon Bedrock authentication, region, and model pins. People using Bedrock for the first time can also open the wizard from the login screen.

**`/slides` does not appear.** This skill builds a new presentation as a Claude Slides artifact from a brief, for example `/slides a quarterly review of the platform team`. It shows up only when three things hold: Claude Code is v2.1.265 or later, artifacts are available in the session, and the Slides template is available on the account. Separate requirements apply to Claude Desktop on a third-party provider.

**`/scroll-speed` is unavailable.** The command adjusts mouse wheel scroll speed interactively, but it works only in fullscreen rendering. The JetBrains IDE terminal does not offer it.

**`/sandbox` is unavailable.** It toggles sandbox mode, and only supported platforms have it.

**`/restart` or `/update` cannot be used.** These two names refer to one command, which restarts Claude Code, resumes your session, and so applies an installed update. The time to run it is when the footer offers it after an update installs. Confirm that you are on v2.1.288 or later with a Pro, Max, or Ultra plan. The install must be native on macOS or Linux, and WSL does not qualify.